# Questions and answers on the knockout bars in the ip-legal `/clearance` skill

The `/clearance` skill, from the ip-legal plugin in Anthropic's claude-for-legal repository, checks a proposed trademark for intrinsic bars: defects that defeat it whatever else is registered. These answers follow the skill's own definitions, and each flag is for an attorney to evaluate.

**Does any inaccurate suggestion make a mark deceptive?**
The deceptive or deceptively misdescriptive flag needs a material misrepresentation. The mark must suggest a quality the goods do not have, and that quality must be one that would matter.

**When does a place name cause trouble?**
The primarily geographically descriptive or deceptive bar is flagged in two patterns: a place name joined to a generic term, or a place name on goods where customers would assume they originate there.

**What about personal names?**
Two bars can apply. If the relevant consumer reads the mark as a last name, the surname bar is flagged. If it invokes a specific identifiable person or institution, the false connection bar is flagged; that bar covers falsely suggested ties to a person, institution or national symbol.

**Can a logo include a flag?**
Flags, coats of arms, insignia and other specifically prohibited elements trigger the prohibited matter flag.

**Which marks face the functionality bar?**
Design marks and trade dress do. A feature is functional if it is essential to use or affects cost or quality.

**Will an offensive mark be flagged as scandalous or immoral?**
No. According to the skill, the USPTO no longer refuses registration on those bases after *Matal v. Tam* (2017) and *Iancu v. Brunetti* (2019). Claude applies false connection under §2(a), which the skill names as the surviving statutory bar in that zone, and skips the struck-down ones.